**Walkthrough: a new GKE Standard cluster, from version check to `helm install`**

An operator has created a GKE Standard cluster with default settings and wants each Claude Managed Agents (beta) session in its own pod through Anthropic's `cma-sandboxes` Helm chart. The controller, gVisor nodes and namespace objects are already in place.

She checks the version first. The chart accepts GKE 1.35, and it accepts 1.36 from 1.36.3-gke.1767000 onward. She adds a maintenance exclusion against minor version upgrades, since an automatic jump to the next minor version can make sandboxes fail. The exclusion can't outlast the end of support for her minor version, so she schedules a manual upgrade before then.

DNS comes next. The **DNS provider** field on the cluster's Google Cloud console page shows kube-dns. She runs:

```bash
kubectl -n kube-system get pods
kubectl -n kube-system get svc kube-dns-upstream -o jsonpath='{.spec.clusterIP}'
```

The first command lists `node-local-dns` pods, so NodeLocal DNSCache is running, as it is by default on new Standard clusters. The second prints the address that replaces `<address>` in `cma-values.yaml`:

```yaml
platform: gke
gke: {dns: nodeLocalCache, kubeDnsUpstreamIP: <address>}
egress:
  clusterCIDRs:
    - 203.0.113.10/32   # Kubernetes API endpoint
  cmaServer:
    public: true
```

Dropping `platform`, `clusterCIDRs` or `cmaServer.public` makes the install fail. (The install guide names the cases where `egress.clusterIsPrivate: true` replaces `clusterCIDRs`.) Dropping `gke` on this cluster is harder to spot: the install succeeds, but sandboxes can't resolve hostnames. With Cloud DNS she would write `gke: {dns: cloudDns}`, and kube-dns without the cache would need no `gke` line.

```bash
helm install cma \
  oci://us-docker.pkg.dev/anthropic-public-registry/sandboxes/charts/cma-sandboxes \
  --version 0.1.2 \
  --namespace cma \
  -f cma-values.yaml \
  --wait
```

She finishes with the preflight check from the install guide in the `anthropics/anthropic-cli` GitHub repository.